**Compaction, clearing and memory solve different problems**

Compaction, tool-result clearing and memory are three context-engineering features with first-party Claude API support, and each covers a separate part of the context problem. Compaction summarizes a long conversation, clearing drops old tool results that can be fetched again, and memory persists notes outside the window. Layering them adds capability and complexity in equal measure: more of the problem is covered, but there are more knobs to tune and more interactions to trace. The question to ask before adding one is which specific problem the workload actually has, rather than whether to use all three.